**`visualize_citations(response)` in the Claude Cookbook**

`visualize_citations(response)` is a Python helper from the Claude Cookbook's Citations notebook. It takes a response from the Claude API, produced with citations enabled on the documents, and returns text with numbered references. The function walks through `response.content` and handles only blocks whose `type` is `"text"`. When a block has a non-empty `citations` attribute, a marker such as ` [1]` is appended to that block's text for each citation. This simplified loop shows the idea:

```python
formatted_text = ""
citation_counter = 1
for content in response.content:
    if content.type == "text":
        text = content.text
        if hasattr(content, "citations") and content.citations:
            for citation in content.citations:
                text += f" [{citation_counter}]"
                citation_counter += 1
        formatted_text += text
```

The full helper also sorts and deduplicates citations.